**Design note: an analytics connector for Claude**

This note plans a remote Model Context Protocol (MCP) server that lets Claude query an analytics product. Users will see it as a connector, mostly in claude.ai and Claude Desktop, with some developers calling it from Claude Code.

**Result size.** Claude limits both how much a tool returns and how long a call runs, and the hosted surfaces (claude.ai and Claude Desktop) set those limits differently from Claude Code, so each tool is sized for both. On claude.ai and Claude Desktop a tool result tops out at roughly 150,000 characters. The query tool will therefore return summarized rows instead of entire tables.

**Long jobs.** A full report export can run past the tool call timeout. The server will handle it with MCP tasks, accepting the export and reporting the outcome later, in the places where a connector call can become a task.

**Files.** Users want to upload a spreadsheet and download a finished report. File transfers cover both directions: a tool can take in a user's file from Claude or send a file back, with the bytes kept out of the tool call and its result. Advertising file transfers commits the server to following the file transfer limits as well.

**Interactive UI.** A chart that users can explore would be an MCP App, meaning interactive UI that the server renders inside a Claude conversation. It would be built into this same server. Because MCP Apps are optional, the chart is deferred to a later release.